Claude Desktop's operational telemetry, meaning the crash reports and product analytics that the app sends to Anthropic, is enabled by default and can be fully disabled. One way to switch it off is managed configuration. A second way exists for an organization that manages Claude Desktop in third-party (3P) mode from the Enterprise Admin Console, the Anthropic-hosted console found under Organization settings on claude.ai: such an organization can disable the telemetry from the console.